# Design note: an S3 archive for Claude Desktop on 3P usage logs

**Goal.** Keep the logs that Claude Desktop on third-party (3P) exports over OpenTelemetry so that usage can be analyzed later.

**Options.** The OpenTelemetry Collector can write those logs to files with the file exporter, which targets a local folder, or with the S3 exporter, which targets a bucket. Either one comes from the collector's contrib distribution. This design uses S3.

**Configuration.**

```yaml
exporters:
  awss3/claude:
    s3uploader:
      region: <region>
      s3_bucket: <bucket-name>
      s3_prefix: desktop
      unique_key_func_name: uuidv7  # no two files get the same name
    marshaler: otlp_json
service:
  pipelines:
    logs:
      receivers: [otlp]
      exporters: [awss3/claude]  # plus your existing exporters
```

Setting `unique_key_func_name` to `uuidv7` ensures that no two files share a name. The prefix `desktop` becomes the top of the path: after a collector restart and a first task or Code session, OTLP JSON files are stored under `desktop/year=<YYYY>/month=<MM>/day=<DD>/hour=<HH>/minute=<mm>/`.

**Access.** The collector needs credentials with write access to the bucket. Read access goes only to the people who analyze the files.

**Data in the archive.** The records from Claude Desktop identify the user. Turning on content capture with `otlpContentCapture` adds content to them, for example what people type and what Claude answers.

**Effects on the shared pipeline.** Two effects follow from `awss3/claude` sitting in the logs pipeline with other components. First, captured content goes to the other exporters in that pipeline too, not just to the bucket. Second, the bucket collects every log that the pipeline receives, so logs from other applications end up in the same files.